**Q: I've used chat with Claude plenty, and I'm honestly struggling to see what a managed agent adds. What do the people behind the launch-your-agent skill think the real gain is?**

The skill's design notes, in `cma-primitives.md` in the anthropics/launch-your-agent repository, argue that the payoff of Claude Managed Agents is Outcomes plus Memory. Outcomes give the agent a self-grading stop condition, which the notes describe as both the safety rail and the quality loop. A memory store is, in their words, "what makes run #10 smarter than run #1." The notes call the memory store a strong candidate for the headline differentiator versus a chat. This is the notes' design argument for a skill aimed at technical founders.